A veterinary clinic's booking assistant gets two kinds of messages. Most are "Are you open Saturday?" A few ask it to fit three pets, two vets and a surgery slot into one morning. The developer wrote a keyword classifier that guesses difficulty and assigns each message a number of reasoning tokens, and it often guesses wrong.

Adaptive thinking on the Claude API removes the need for that classifier. On supported models such as Claude Opus 5.6, Claude determines for each request whether to think and for how long, and the developer sets no token budget. The scheduling puzzle gets the reasoning that it needs, and the opening-hours question stays fast.

The request sets `thinking` to `{"type": "adaptive"}`. Two controls remain for steering: the effort level, which changes how often and how deeply Claude thinks, and guidance written in the prompt.